Ahead of the season, a ski resort operator made claude.ai projects for lift operations, rentals and lessons. Nobody has worked in several of them yet, and one older project was deleted. The developer building the resort's project register finds none of these in spend or activity reports.

Those reports cover only projects with spend or activity in a chosen period. List projects in the Compliance API lists every project, including projects that nobody has used and deleted classic projects (classic being the kind outside the new projects experience). Each project's ID is in `id`.

The call needs the Compliance API turned on and the `read:compliance_user_data` scope. A key with that scope can read all of the organization's chats, files, and projects, so it belongs on a separate key from the one that sets project tags (beta, header `ce-project-tags-2026-10-09`).